**Q: I just ran `m5-onboard go` on the Cardputer-Adv from my Code-with-Claude Makers kit and got a big `DONE` banner. Do I have to keep it plugged into my laptop now, and how do I even turn it off?**

You can unplug it. The m5-onboard skill, part of the cwc-makers plugin in Anthropic's claude-plugins-official repository, says the device is ready to use on its own once `m5-onboard go` finishes at the `DONE` banner. Power is controlled by a slide switch on the right edge of the Cardputer-Adv, and the same switch turns it both on and off. When no cable is attached, the board runs from its internal LiPo battery. Plugging in USB-C charges that battery.